A car-rental kiosk assistant sends the same long fleet handbook to Claude Opus 5 with every customer question. The developer wants to stop paying full price for identical text, and to know whether the saving would look the same on another model.

Prompt caching stores a repeated prompt so that later requests read it at a lower rate. On Claude Opus 5 a cache read costs $0.50 per million tokens (MTok), which is 10% of the $5 base input price. That share differs by model:

| Share of base input price | Models |
| :---- | :---- |
| 10% | Claude Opus 5 |
| 5% | Claude Opus 5.6, Opus 5.5, Sonnet 5.6, Sonnet 5.5 |
| 2.5% | Claude Fable 5.2, Mythos 5.2, Fable 5.1, Mythos 5.1 |

To compare, multiply each model's own base input price by its own share. Claude Opus 5.6 gives 5% of $4, or $0.20 / MTok.